**Counting model runs inside one Claude API request**

One call to the Claude API can run a model more than once. A Messages API request that uses a server tool might run the model, execute the tool, then run the model again. In an OpenTelemetry trace, each run gets its own `INTERNAL` span with nothing nested beneath it. The API emits these spans for Managed Agents sessions as well as Messages API requests. The span's name is `anthropic.model_request`.